**Confirming an assertion is for this server, this client and a user**

Before issuing an access token for a Claude connector, an authorization server needs the signed JWT to be addressed to it, tied to the requesting client, and about a subject. Being addressed to it means `aud` reproduces the server's published `issuer` exactly, as a plain string or a single-element array. Being tied to the client means the token request's `client_id` and the claim of that name are equal. Having a subject means `sub` is present. Enterprise Managed Auth, on Claude Team and Enterprise plans, calls these the Audience, Client and Subject checks.